A Python status checker at an online tutoring platform crashes on two school accounts because a field it expected to hold an object came back as `None`. The field is `programs.efs` on the customer's user profile, which reports the customer's Enterprise Frontier Safeguards (EFS) status from Anthropic.

An empty value means different things depending on what the platform did earlier. For the first school, the team had removed the EFS eligibility mark, so the empty value is expected. Nobody removed the second school's mark. That is the case Anthropic calls "A customer has no status", and it needs follow-up.

The checker therefore needs to know whether the platform removed the mark before it raises an alert. The empty value is `null` in general, `None` in Python and Rust, `nil` in Ruby, and `Optional.empty()` in Java.